**Do I really have to capture a screenshot after each click and keystroke? That feels slow and expensive. I'm building the executor for Claude's browser use tool.**

You don't. With `browser_toolset_20260801`, Claude typically closes a batch (several calls in one turn) with its own observation call: `screenshot`, `read_page`, or `get_page_text`. A brief text acknowledgment such as `Clicked element ref_3.` works for a click in the middle of a batch.

To save a round trip, your application can volunteer an observation, for example a fresh screenshot or accessibility tree, as an additional content block on the batch's last result. One restriction applies. Results for tab-management calls (`new_tab`, `switch_tab`, `close_tab`, `list_tabs`) must consist of a single `browser_state` block, so place the extra block on the last result that belongs to some other kind of call.